**Telling Claude that a memory file operation failed**

Suppose Claude asks to delete `/memories/old_file.txt` and the file is missing from your storage. The application answers with a tool result whose `content` holds the message and whose failure flag is switched on:

```json
{
  "type": "tool_result",
  "tool_use_id": "toolu_01C4D5E6F7G8H9I0J1K2L3M4",
  "content": "Error: The path /memories/old_file.txt does not exist",
  "is_error": true
}
```

That flag is `is_error`, and setting it to `true` is how errors from the Claude API's memory tool get back to Claude. Developers who have implemented the text editor tool will recognize the approach, as the two tools handle errors in similar ways.